A customer with no tokens of their own, because they approved just the deprecated `org:billing_attribution` scope, can be given them in three steps. This is part of the Linked billing beta on Claude Platform. Begin in the Claude Console on the OAuth app's **Permissions** tab, enabling **Offline access** and, under **Billing**, the `billing:attribution` scope. Next, check that a default workspace is set for the app. Finally, send the customer through approval once more, with their existing user profile and without unlinking, and ask for these scopes:

```
billing:attribution offline_access
```